It is Friday evening at a weekend hackathon, and a student's team wants an autonomous assistant that sorts donations for a food bank. She already has Claude Code open and would rather spend her hours on the app than on initial agent setup.

Claude Code can set up the agent for her. The product she needs is Claude Managed Agents, Anthropic's beta offering for creating autonomous agents, and the onboarding command to enter in Claude Code is:

```text
/claude-api managed-agents-onboard
```

In Claude Managed Agents, an agent means the model, system prompt, tools, MCP servers, and skills. The command is an alternative to working through setup by hand, where the path is to create an agent, set up an environment (the configuration for where sessions run), start a session, and stream the agent's responses.